HIPAA-ready Enterprise plans change how access to claude.ai's Security posture page can be granted. Custom roles in these organizations have no **Security posture** row on the **Admin permissions** tab, and that row is what holds the **Can view** and **Can manage** settings. In any organization whose custom roles lack the row, three kinds of role give access to the page: **Owner**, **Primary owner**, and custom roles with **Owner access**. As always, Security posture must also be available to the organization.